Roles that accept Anthropic's calls for a whole organization may also accept calls made for that organization's other customers. That is what the Terraform setup for a Claude Enterprise Frontier Safeguards (EFS) bucket on Amazon S3 produces when no customer is named: the scope is everything under `organization_id`. A bucket meant for a single customer of a company that offers Claude needs the roles restricted to calls for that customer alone. The restriction comes from passing the customer's ID, which begins with `uprof_`, as `user_profile_id` (empty by default) on each apply, unless the value is already written into the file.